**`@server.event` in the SEP-3415 Python example**

`@server.event` registers an event type and its check function in the non-normative Python example of SEP-3415, the Model Context Protocol (MCP) Events Extension (2026-10-05). It takes a `name`, `description`, `input_schema` and `payload_schema`. The decorated function receives `context`, `arguments` and `cursor`. With a `None` cursor it returns the current position and no events. Otherwise it queries Gmail from the cursor, keeps messages that match the arguments, and returns them with a new cursor.

```python
@server.event(
    name="email.received",
    description="New email arrives",
    input_schema={ ... },
    payload_schema={ ... },
)
async def check_email(context, arguments, cursor):
    if cursor is None:
        current = await gmail.history().get_current_id()
        return EventResult(events=[], cursor=current)

    history = await gmail.history().list(startHistoryId=cursor)
    events = []
    for msg in history.messages:
        if matches_arguments(arguments, msg):
            data = {"messageId": msg.id, "from": msg.sender, ...}
            events.append(Event(name="email.received", eventId=msg.id, data=data))
    return EventResult(events=events, cursor=history.historyId)
```